**Two triggers for a revert**

A revert in eval hill-climbing removes a round's change from a Claude-powered app, and `/claude-api hillclimb` has two triggers for it. The first is a train score that rose while the test score didn't: the change overfit to the train cases that the analyzer (the subagent that reads failures) studied, so the next round tries a different angle. The second is a round that regressed on train too. Either way, the revert comes before the next round begins, which avoids stacking new changes on a bad one.